**Q: My manager wants to know how our referral campaign is doing, and I'd like Claude to look it up instead of me digging around. What can the GrowSurf plugin actually read about a campaign?**

The GrowSurf plugin for Claude lists five tools for reading campaign data, all starting with `growsurf_get_campaign`. The plain `growsurf_get_campaign` is for the campaign itself. Two are for analytics: `growsurf_get_campaign_analytics` and `growsurf_get_campaign_activation_analytics`. The remaining two, `growsurf_get_campaign_design` and `growsurf_get_campaign_emails`, are named for a campaign's design and its emails. For a performance question like your manager's, the two analytics tools are the relevant ones, and the plugin's Claude marketplace listing names reading analytics among its uses.